Over several weeks, a school principal has tuned a long planning prompt: check the Outlook calendar and inbox, flag meetings that need prep, use tight spacing and Arial, save as a Word document. He keeps it in a note and pastes it into Claude every Monday.

He can create and save the refined workflow as a Skill. Skills teach Claude how to complete a task the same way the user does: searching the right sources, including the right information and styling, and saving in the correct format. Once his weekly-planning workflow is a Skill, Claude can automatically complete the task in any chat. The time to make the Skill is after the workflow is refined, and Claude itself can be used to create a custom Skill.